Compliance API access depends on a credential's type and scopes. The Safety Case endpoints accept some Compliance Access Keys and Console Admin API keys. Reading a flagged message takes an access token in place of a key. The Activity Feed is open to any key with the `read:compliance_activities` scope. Every remaining endpoint requires a Compliance Access Key that carries the relevant scope.